**Incident report: a round that measured the infrastructure**

*Background.* A team was running `/claude-api hillclimb`, which re-runs a fixed eval after each change to a Claude-powered app. Their API quota was shared with a batch job owned by another group.

*What happened.* A prompt edit went into an unattended pass, and the score came back far below the baseline, the unmodified starting version. Many cases had scored zero.

*Evidence.* The team opened `errors.jsonl`, where retries, timeouts and served-model mismatches are recorded per round. Retries and timeouts were far above the baseline's level. A round whose error profile departs grossly from the baseline's is void, so the score was excluded from comparison and the round was scheduled to run again.

*Cause.* The runner combined maximum concurrency with a hot retry loop, one that retries with no jittered backoff. Where quota is shared, that pairing converts someone else's burst into your zero scores, and here the burst came from the batch job.

*Actions.*

1. Retries now back off with jitter.
2. Concurrency stays as high as the rate limit allows. The pace of the loop is set by how quickly each pass finishes, and high concurrency is appropriate once jittered backoff is in place.
3. A canary precedes every unattended or expensive pass. It runs one case and compares its errors and latency with the baseline's profile, and a degraded result holds the round so that the full pass is not burned.